Reviewing the other side's document (counterparty paper) with tracked changes in Word and then drafting the reply in Outlook is the workflow Anthropic uses to show Claude working in tools that legal teams already use. The demonstration appears in "How legal teams can get started with Claude," an on-demand Anthropic webinar presented by Robert Mahari.